Before a plant's system is connected through screen-level automation, the customer has to do two things: accept explicitly that the method is fragile, and confirm that their vendor agreement allows it. The customer must also hear a direct warning that the automation is going to fail and that the failure will come with no useful error. Claude receives these instructions from the `custom-connector` skill in the Claude for Manufacturing plugin, whose seven-tier access ladder places screen-level automation (RPA) at Tier 6 and advises against it.